Preflight checks for tools and annotations for trust and sensitivity were each the subject of a Draft proposal for the Model Context Protocol (MCP) on 2026-04-20, when the Tool Annotations Interest Group placed them on its initial discussion agenda. The proposal covering preflight checks is SEP-1862, "Tool Resolution (preflight checks)", by @SamMorrowDrums. The one covering trust is SEP-1913, "Trust and Sensitivity Annotations", by @SamMorrowDrums and @rreichel3.